The `type` field of each content block is what code should use to pick out the parts of a Claude API response. Position is unreliable on Claude 5 and later models and Claude Mythos Preview, where thinking is on when the `thinking` parameter is omitted and a response can therefore begin with `thinking` blocks. The same default affects the output limit: leave room for thinking in `max_tokens`. That parameter is `maxTokens` in the Java and PHP SDKs and `MaxTokens` in the C# and Go SDKs.